A museum's audio-guide team hit two puzzling failures in one afternoon. An intern reused the app's workspace-scoped API key to list organization members; `GET /v1/organizations/me` answered, and the member call did not. Later a colleague pasted the Admin API key into the script generator that sends prompts to Claude, and that failed too.

The credentials are separated in both directions. Workspace-scoped API keys do not work on Admin API endpoints, and `GET /v1/organizations/me` is the one exception, which is why the intern's first call misled him. An Admin API key (`sk-ant-admin...`) does not work on the Messages API, and neither does an OAuth token whose only scope is `org:admin`.

The team should keep the workspace-scoped key in the script generator. The member tooling needs an Admin API key, an organization-scoped API key linked to a user or service account, or an `org:admin` token.